**What counts as one "turn" for the web fetch limit?**

*After I return a `tool_result` from my own tool, that's a new HTTP call to the Messages API. Does Claude get a fresh allowance of fetches?*

Usually not, because `max_uses` on the web fetch tool is counted per turn, and one turn can span several requests. A request continues the current turn in two cases: it resumes after `pause_turn`, or its last message contains only `tool_result` blocks. Fetches from earlier requests in that turn count against the limit. The exception is fetches Claude ran from code execution through dynamic filtering (`web_fetch_20260209` or later), which don't carry over. Resumable Messages, in beta, also differ: after resuming with a resumption token, `max_uses` applies to each request.